Claude Opus 5.5 carries long, multipart work through to the end better than Opus 5 did, according to Anthropic. For that reason Anthropic advises users to say what done looks like in the first message. That opening message should describe three things: the goal, the finished output, and when Claude should stop and ask. This replaces the habit of prompting Claude with instructions one at a time.